Asking Claude one question and printing the answer looks like this in the `anthropic` Python SDK 1.x:

```python
message = client.messages.create(
    model="claude-opus-5-6",
    max_tokens=256,
    messages=[{"role": "user", "content": "Why is the sky blue?"}],
)
print("".join(block.text for block in message.content if block.type == "text"))
```

The 0.x equivalent wrapped the question in prompt constants and used an interface that 1.x no longer ships, Text Completions:

```python
client.completions.create(
    model="claude-2.1",
    max_tokens_to_sample=256,
    prompt=f"{HUMAN_PROMPT} Why is the sky blue?{AI_PROMPT}",
)
```

Three arguments differ between the versions: `prompt` gives way to `messages`, `max_tokens_to_sample` to `max_tokens`, and the `model` value is updated because `claude-2.x` models are retired.